In a dental clinic's scheduling assistant, Claude now and then asks in one reply both to register a new patient and to book that patient's appointment. The booking needs the registration to exist first. The developer still wants unrelated lookups, such as two dentists' calendars, to arrive together, so switching bundling off entirely seems too blunt.

A system prompt line addresses this on the Claude API. Parallel tool use lets Claude put several tool calls in one response, and the following instruction reduces how often dependent calls share a batch:

```text
Only batch tool calls that are independent of each other.
```

The line reduces such batches without promising to eliminate them. The code should still handle one, for instance by running it sequentially and returning `is_error: true` for any call that wasn't run.